# Briefing for an analyst who joins the ZDR eligibility check

You are being given access to Anthropic's eligibility list, which our company uses to decide which customers of our Claude-based product ("end customers") can be offered zero data retention (ZDR) on the models the check covers.

**What you will receive.** Anthropic issues the list in versions. A version is a single, complete CSV file, and its ID begins with `elst_`. Below the header row are two columns: `legal_name` and `domains`. Several domains are separated by semicolons, and for some companies the column is blank.

**How to handle it.** Our Agreement with Anthropic makes the list confidential. Eligibility checking is its only permitted use, and it goes only to colleagues inside our organization who need it for that work.

**Where matching runs.** The comparison happens on our systems, using either our tools or the matching script that the Anthropic account team provides. End-customer names are not sent to Anthropic for this check.

**Rules for each row you check.** Work from the company's primary domain and disregard personal email domains such as `gmail.com`. Treat every legal entity as its own case, subsidiaries and government agencies included. Finding a parent company on the list says nothing about its related entities unless Anthropic confirms the coverage in writing.

**If the list doesn't arrive.** The beta Claude API request that finds versions can return a 404. The things to confirm are that the Platform Zero Data Retention terms were accepted and that the credential comes from the organization serving our end customers. Access may lag by a few minutes; a lasting 404 or an empty `data` list goes to the account team. Companies whose end customers apply to Anthropic directly never get the list, so for them that 404 is normal.